Re-issuing a Claude API turn after unparseable streamed tool JSON needs a limit, and that limit applies to back-to-back failures of a single turn. A hand-written streaming tool loop using the Anthropic Python SDK gives up when the failure count passes 2 and zeroes the count whenever a turn streams successfully. The handler catches only `ValueError`, a class that API errors do not belong to, so those keep propagating. The count lives in a variable such as `json_retries`.

```python
while True:
    try:
        ...  # stream the turn, then get_final_message()
        json_retries = 0
    except ValueError:
        json_retries += 1
        if json_retries > 2:
            raise
        continue
    ...
```